**We resell a chatbot and give each client a workspace on Claude Platform on AWS. A colleague says the worker for client A can never touch client B's workspace. Is that airtight?**

For API calls, it can be arranged. IAM policies on Claude Platform on AWS can name a workspace's Amazon Resource Name (ARN), and with a workspace per customer, those policies can limit each IAM principal (the identity making the call) to a single customer's workspace. Client A's worker would be allowed on A's ARN only.

"Airtight" overstates it once the Claude Console is involved. A Console session spans the entire organization, not one workspace, and some Console pages bypass IAM checks. The per-customer limit is therefore incomplete for anyone using the Console.